**Can I import memory from another AI provider on older Claude memory?**

Someone switching to Claude from a different AI provider can carry stored memories across with the built-in import flow (experimental, on the web and Claude Desktop), even without the new memory version. One group is excluded for now: Enterprise plans still on the older version cannot import. To check which version applies, open Settings. Finding Memory inside Settings > Capabilities, or a setting labeled "Generate memory from chat history" in the updated layout, means the account is on Claude's legacy memory experience.